`image_input`, `thinking`, `structured_outputs` and `context_management` are entries under a model's `capabilities` in the Claude Models API. In the Anthropic Python SDK, each check ends in `.supported`. The `image_input` entry stands for vision, and adaptive thinking is found at `thinking.types.adaptive`. Here `caps` is `m.capabilities`, guarded because it can be `None`:

```python
m = client.models.retrieve("claude-opus-4-8")
if caps := m.capabilities:
    caps.image_input.supported
    caps.thinking.types.adaptive.supported
    caps.structured_outputs.supported
    caps.context_management.supported
```